**Why daily rows vanish after migrating**

An integration that never set a bucket size on Claude's legacy Usage and Cost API received daily data, because `bucket_width` fell back to `1d`. Ported unchanged to the beta Usage and Cost Analytics API, the request returns whole-range totals instead, since nothing is bucketed by default. Cost reporting gains options in the move: per-minute (`1m`) and hourly (`1h`) buckets and all filters work on the cost endpoint. The renamed parameter is `time_bucket_width`, and setting it to `1d` restores one-day rows.